Wrong results are possible when an HTTPS server is tested with the `openssl` that ships with macOS, since that program is LibreSSL. Mac administrators therefore install OpenSSL before checking servers for the Claude Desktop security change "Claude may stop connecting to some older servers", whose steps apply to Claude for Government and Claude Desktop on third-party (3P). Windows administrators work in Windows Subsystem for Linux (WSL) or Git Bash. In every case the terminal must be Bash with OpenSSL 3 or later, confirmed when this command's output begins with `OpenSSL` and such a version:

```bash
openssl version
```